Adaptive thinking by default, extended thinking on request, and no off switch: that combination of Messages API behavior describes Claude Mythos Preview. A request to it that sets the `thinking` type to `"disabled"` fails with a 400 error. One that sets `"enabled"` with `budget_tokens` gets extended thinking, a deprecated mode in which Claude thinks against a token budget. One that sets `"adaptive"`, or omits `thinking` altogether, lets Claude determine whether and how much to think, and `"adaptive"` is preferred over `"enabled"` on this model.